**The `claudeMd` key in Claude Code**

`claudeMd` is a key in Claude Code's `managed-settings.json` that holds managed CLAUDE.md content, meaning organization-wide instructions, as a string. It replaces the need to deploy a separate CLAUDE.md file. This example adds two behavioral instructions:

```json
{
  "claudeMd": "Always run `make lint` before committing.\nNever push directly to main."
}
```

Claude Code honors the key in managed and policy settings only. A `claudeMd` value placed in user, project, or local settings has no effect.